**Why the plant's usual tolerance stays off a text-only part**

With no drawing there is no general tolerance note, so the `rfq-to-quote` skill in Claude for Manufacturing does not fill in the plant's customary tolerance when a written spec omits one. The value stays null and is listed on `unreadables`. Omitted dimensions get similar treatment: they are never made up, they join `unreadables`, and they are sent to the customer as questions. If a feature depends on such a dimension to be modelled, it is left unbuilt. These rules govern Path A, which builds an estimating model from text specifications alone.